**`connection-change` in Zoom Component View**

`connection-change` is the event that reports connection updates in the Component View of the Zoom Meeting SDK for Web. An app listens with `client.on` and receives a `payload`. When `payload.state` equals `'Closed'`, the connection has closed, and `payload.reason` explains why. The Zoom plugin in Anthropic's knowledge-work-plugins repository gives this listener as its pattern:

```javascript
client.on('connection-change', (payload) => {
  if (payload.state === 'Closed') {
    console.error('Connection closed:', payload.reason);
  }
});
```